To get structured fields out of scanned delivery receipts every time, a logistics developer switched from letting the model choose a function to requiring one. Input counts rose by roughly 120 tokens per request.

The increase comes from the tool use system prompt, which the Claude API adds automatically when a request includes `tools`. Its size depends on the model and on `tool_choice`. With at least one tool provided:

- Claude Opus 5 and Claude Haiku 5.5: 286 tokens for `auto` or `none`, 406 for `any` or `tool`.
- Claude Opus 4.8: 290 and 410.
- Claude Sonnet 5: 354 and 474.
- Claude Opus 4.7: 675 and 804.

The gap is 120 tokens on each of these models except Claude Opus 4.7, where it is 129. The counts are billed in addition to tool definitions and `tool_use` and `tool_result` blocks.